**Q: Otter.ai MCP server for Claude: which tools?**

There are three. The Otter.ai listing in the Claude marketplace shows these tools for Otter's MCP Server:

- `get_user_info`
- `search`
- `fetch`

The listing gives these names without a separate description for each one. It describes the server as a whole: it integrates with Otter.ai's meeting intelligence platform and lets users search meeting transcripts, retrieve conversation records, and extract insights. Meetings can be found by date, participants, or topics, and their full transcripts, summaries, and action items can be accessed.